# Reference card: layouts for a turn that carries a late result

**Feature:** async tools in the Claude Messages API.

**Term:** a late result is a `tool_result` block for a call whose first result had `status: "running"`. A request with a running or late result also needs the wait tool in `tools`.

**Rule:** when a late result is sent, results lead and all other content trails. A violation returns a 400 `invalid_request_error` containing `` `tool_result` blocks must come before other content ``.

The table compares ways to arrange a turn when a user's text or image is waiting alongside the late result.

| Layout after Claude's last response | Content-order outcome | User's content kept? |
|---|---|---|
| One `user` message: late result, then text or image | Satisfies the rule | Yes |
| One `user` message: text or image, then late result | 400 error | Request rejected |
| `user` message with text or image, then `user` message with late result | 400 error | Request rejected |
| The standalone message from row 3 moved after the results | Satisfies the rule | Yes |
| The standalone message from row 3 removed | Satisfies the rule | No |

Row 3 fails for the same reason as row 2. Consecutive `user` messages are merged, so splitting the content into an earlier message leaves it ahead of the result. Rows 4 and 5 are the two accepted repairs for row 3: relocation preserves the content, and removal discards it.

A turn in the row 1 shape, with a placeholder for the call's `id`:

```json
{
  "role": "user",
  "content": [
    {"type": "tool_result", "tool_use_id": "backup_call_id",
     "status": "completed", "content": "Backup verified."},
    {"type": "text", "text": "Schedule the next one for Friday."}
  ]
}
```